Internal sharing / snippet hosting is a context entry in `autoMode.environment`, the setting that tells Claude Code's auto mode classifier about your environment. It covers services for sharing snippets. By default the classifier, which reviews tool calls in place of routine permission prompts, treats public paste and gist services as outside the trust boundary, and it keeps doing so until you name one in this entry.